**Q: As I understand it, `/explore-data` flags a pair of metrics when the correlation is above 0.7 in either direction. Have I got the cutoff right?**

You have. The `/explore-data` skill in the data analyst plugin of Anthropic's knowledge-work-plugins GitHub repository tells Claude to flag strong correlations, defined as |r| > 0.7, for investigation. Because the threshold uses the absolute value of the correlation coefficient r, strong negative correlations count along with positive ones.

That instruction is one of four for exploring numeric columns. Claude is also told to compute a correlation matrix for all metric pairs and to check for non-linear relationships, such as quadratic or logarithmic ones. The remaining instruction is a warning: correlation does not imply causation, and Claude is told to flag this explicitly.